A coding agent on Claude Fable 5.2 edits files through tools, and its author wants Claude told to run the tests after every tool call without hurting prompt caching.

The cache-safe pattern on the Claude API only ever appends. After each user message that carries `tool_result` blocks, add a new system message and leave all earlier copies untouched:

```json
{"role": "system", "content": "Run the tests before continuing.", "clear_at": "next_user_message"}
```

This form requires the beta `mid-conversation-system-clear-at-2026-08-21`, available wherever mid-conversation system messages are. Each copy renders for one turn and then costs no input tokens.

Without the beta, the reminder goes in a `text` block placed after the `tool_result` blocks within the same user message. Earlier copies stay there too, since removing one makes the cache miss from that point. Claude Sonnet 5.5 is an exception: it can ignore either form when sent after every tool result.